Overnight, a music label's agent works through royalty statements, and some jobs sprawl far beyond what they merit. The developer's workaround is a home-made counter in the agent loop. The label has accounts on both Amazon Bedrock and Claude Platform on AWS and must pick one.

Task budgets are the Claude Platform feature for giving a task a budget. They are in beta, and a request enables them with the beta header `task-budgets-2026-03-13`. The header works on the Claude API, Claude Platform on AWS, Google Cloud Vertex AI and Microsoft Foundry.

Amazon Bedrock does not support task budgets, so sending the header there won't provide them. Of the label's two accounts, Claude Platform on AWS, which Anthropic operates, is the one that fits. Staying on Bedrock means a different approach, such as keeping the counter.